**Adding an HTTP method to existing credentialed access in OpenShell**

A binary may already hold credentialed reach to a host and port and then need one more HTTP method there, often a mutating one such as PUT, POST, PATCH or DELETE. In NVIDIA OpenShell, a proposal for that extra method on the same (binary, host, port) shows the reviewer precisely which method is new, and the reviewer judges whether it belongs to the agent's task. The prover described in OpenShell's v0.1.2 policy advisor guide names this finding `capability_expansion`.